# The error still wants a header I thought I sent

You added `"drop_block"` to a `claude-haiku-5-5` request to get past the "bound to a different conversation" error, and the Claude API keeps asking for a header. That response has one meaning: the header never reached the API.

```text
anthropic-beta: thinking-binding-controls-2026-08-01
```

With an Anthropic SDK, confirm that the call goes through the beta Messages method and that this beta name is passed to it. That's how an SDK sends `thinking.block_binding.prefix_mismatch_behavior`, the preserved-thinking control for blocks whose earlier content has changed.